**Generation settings that an MCP client may ignore**

A client's model might not support every setting that a Model Context Protocol (MCP) server asks for, so three sampling parameters can be changed or dropped by the client. Randomness, raised for more varied output or lowered for stability within a provider-dependent range, is set by `temperature`. An array of sequences that end generation goes in `stopSequences`. Extra provider-specific parameters go in `metadata`. Sampling lets servers request completions via clients, and protocol version `2026-07-28` marks it as deprecated.